**A self-check for engineering leaders, based on Anthropic's Code Modernization Playbook**

These questions let a leader compare an organization with the pattern that Anthropic's Code Modernization Playbook describes in its chapter on what blocks digital transformation.

**Has investment produced a tangible return?** The playbook observes that many IT and engineering organizations have spent significantly on tools, platforms and talent and still struggle to achieve tangible ROI. If that matches, check for the three trends it names: decreasing developer productivity, difficulty with talent acquisition and retention, and rising technical debt and security risks.

**Is technical debt limiting innovation?** A yes is a common answer. In a Protiviti survey that the playbook cites, nearly 70% of organizations named technical debt as a primary inhibitor of their ability to innovate.

**Have the systems kept up with regulation?** According to the playbook, legacy systems stay static as compliance requirements evolve, which opens an ever-widening gap between regulatory demands and system capabilities.

**What does "working" mean on the team?** The playbook warns that organizations grow afraid to touch "working" systems, and that the word often stands for "we're afraid to verify if it actually works correctly."

**Is needed change being deferred out of fear?** The sign the playbook describes is risk-averse paralysis, in which teams know change is necessary yet dread what might follow from attempting it. It says the status quo that results becomes increasingly untenable.